# Troubleshooting: "Cannot launch Claude Code" in a JetBrains IDE

**Symptom.** The Claude Code plugin for JetBrains IDEs displays the notification "Cannot launch Claude Code".

**Cause.** The `claude` command isn't on your PATH. The plugin depends on that command: it runs `claude` in the integrated terminal and connects to it, and it ships without a CLI of its own.

**Fix 1: install the missing half.** Installing only the plugin is not enough. Install the Claude Code CLI as well.

**Fix 2: tell the plugin where the CLI is.** When `claude` is installed in a place the IDE can't find, open **Settings → Tools → Claude Code [Beta]** and enter the full path under **Claude command**, such as `/usr/local/bin/claude`. The field takes a custom command, so `claude` and `npx @anthropic-ai/claude-code` are also valid examples.

**Fix 3: WSL users.** Set **Claude command** to the line below, with your own WSL distribution name in place of `Ubuntu`:

```text
wsl -d Ubuntu -- bash -lic "claude"
```

**Silencing the message.** The same settings page has **Suppress notification for when Claude Command is not found**, which skips notifications about the missing command. Next to it, **Enable automatic updates** checks for plugin updates and installs them, and they are applied on restart.

**A separate check for remote setups.** With JetBrains Remote Development, the plugin has to be installed on the remote host through **Settings → Plugin (Host)**. The local client machine is the wrong place for it.